**How to list and look up Claude Tag Slack workspaces**

These steps use List Slack Workspaces, a beta organization endpoint of the Claude API for Claude Tag:

```
GET /v1/organizations/claude_tag/slack_workspaces
```

1. **Call the endpoint to see the organization's workspaces.** The response covers Slack workspaces that the organization owns and that are set up. They are sorted by `created_at`, so the most recently created one comes first.

2. **Pass `slack_workspace_id` when you want one workspace.** This parameter takes the workspace's Slack identifier. If the workspace is set up, `data` holds it, and if it is not set up, `data` comes back empty. A workspace of a Slack Enterprise Grid that the organization has connected behaves differently: it returns 404 until it is set up.

3. **Decide whether you need inherited values.** With `include_inherited=true`, the `settings` of each listed workspace holds what applies in that workspace. Be ready for a 503 on such a request. If a settings level could not be read, the request fails with that status rather than resolve against the unreadable level.

4. **Keep `include_inherited` constant while paging.** A `page` cursor resumes only a request that has the same `include_inherited`. A cursor that came from a request with `include_inherited=true` has to be sent with `include_inherited=true` again, and it does not resume a request that uses a different value.